`match_subject_prefix` in the Claude Console's authentication history means that a JWT's `sub` claim failed the federation rule's `subject_prefix` during a Workload Identity Federation exchange. It is one instance of a wider case: the JWT passes verification, its claims do not satisfy the rule's `match` block, and Anthropic returns `401 authentication_error`. Decode the JWT and compare each claim with the rule. Remember that `subject_prefix` is case-sensitive and that `audience` requires an exact element match.